An admin of a Claude Enterprise organization who searches the Compliance API activity feed for checks of GitHub-hosted plugin marketplaces will not find them there. Testing whether a marketplace in a public GitHub repository would sync into claude.ai adds no record to that feed. The call in question is the Plugins API's Validate Plugin Marketplace Repository endpoint, `POST /v1/organizations/plugin_marketplaces/validate_repository`.